Custom video layouts made with Zoom's Layers API, real-time shared state in meetings, and apps that run inside Zoom meetings all lead to one skill in the partner-built Zoom plugin for Claude. The plugin's `zoom-general` skill, in the anthropics/knowledge-work-plugins repository, names these scenarios Immersive Experiences, Collaborative Apps and In-Meeting Apps, and maps each to `zoom-apps-sdk`. Of the three, only In-Meeting Apps also lists `zoom-oauth`.